**Can I dry-run a plugin marketplace sync before connecting the repo? One of ours is private, if that matters.**

Yes. The Claude Enterprise Plugins API has two endpoints that report what a synchronization of your marketplace content would do, and neither one connects or stores anything:

- `POST /v1/organizations/plugin_marketplaces/validate_repository` reads a public GitHub repository.
- `POST /v1/organizations/plugin_marketplaces/validate_archive` reads a `.zip` of the marketplace directory that you upload.

Privacy of the repository decides which one you pick. For your private repository, zip the marketplace directory and send it to `validate_archive`. The same endpoint suits any repository that `validate_repository` cannot read, such as one on a host other than GitHub.